**Q: If a Claude Desktop user walks away from our Enterprise Admin Console settings, what do I still have to work with?**

Three kinds of control keep applying after a user stops using your organization's console settings:

- **Device management:** deploy the `forceLoginOrgUUID` key in a machine-level managed profile. This needs Claude Desktop 2.37337.0 or later, since earlier versions ignore the admin console when the key is set.
- **Network:** at your firewall or secure web gateway, block inference endpoints other than your provider's, and limit `api.anthropic.com` and `claude.ai` to your Claude organizations with tenant restrictions.
- **Inference provider:** use the provider's own access policies to set who can send it model requests, whichever app or configuration the requests come from.